# Financial Due Diligence in Philanthropy and the Origin of Grant Guardian

Financial due diligence is the review of a nonprofit's finances that takes place before a grant is awarded. The Claude Enterprise customer case study on the Patrick J. McGovern Foundation (PJMF) describes this step as lacking standardization across the industry, which creates inefficiencies and inconsistencies for funders and applicants alike. It adds that many organizations hand the work to staff who have no specialized financial training. Those staff analyze complex documents that arrive in various formats, and the result is time-consuming manual work and potential errors.

PJMF is a global philanthropy focused on AI and data for good, listed in the case study as a small organization in North America. It ran into these problems in its own grant making. Nick Cain, the foundation's Vice President of Strategy & Innovation, described the experience: "Documents come in different formats, so you're left doing inefficient work hunting through them to find the right numbers. You might transcribe things incorrectly."

Only a few private foundations have an in-house team of engineers and data scientists, and PJMF is one of them. It decided to build a solution for the whole philanthropic sector and chose Claude to do it. The result is Grant Guardian, a tool that uses Claude to standardize how grant makers review nonprofit finances.

PJMF President Vilas Dhar placed the tool in a wider context. Philanthropy, he said, "has often worked at a disadvantage—navigating complex and important decisions with technology that's not fit for purpose." He called Grant Guardian an early example of how AI systems like Claude can help foundations engage more thoughtfully, understand more deeply, and better align their work with the needs of partners at the frontlines of social change.